**One line for a Gradle build**

For weeks, Amara's three-person logistics startup has passed around a homemade Java class that talks to Claude, copying it between repositories and fixing the same bugs twice. All their projects build with Gradle, and she wants a declared dependency in place of the copied file.

The Anthropic SDK for Java covers that need, since it provides access to the Claude API from Java applications and is published on Maven Central. To install it with Gradle, Amara adds this dependency line to each project:

```kotlin
implementation("com.anthropic:anthropic-java:3.27.0")
```

The string has three parts separated by colons: the group ID `com.anthropic`, the artifact ID `anthropic-java`, and the version, here 3.27.0. The projects must run on Java 8 or later. After the dependency is added, `AnthropicOkHttpClient.fromEnv()` creates a client configured from the `ANTHROPIC_API_KEY` environment variable.